Conformance results for official Model Context Protocol (MCP) SDKs are published, and each SDK produces them by running one shared set of tests against its own default branch. Those tests supply the measurement behind the conformance requirement of the MCP SDK tiers. They make up the MCP conformance test suite, which is hosted on GitHub at https://github.com/modelcontextprotocol/conformance.